How much of a portfolio the holdings make up, and when they were first bought, is context that a user can state to Claude in the same prompt that requests market data. In one worked example, the user says that MSFT and AAPL account for 60% of the portfolio and that the initial investments date from Q1 2024. Those details end the FactSet prompt in the Retrieve phase of the portfolio performance review, a financial analysis workflow taught by Claude Academy.